The task budgets beta, opened on Claude Opus 4.7 on April 16, 2026, let a developer hand Claude an advisory token budget for one full agentic loop. Four things fall within that budget: thinking, tool calls, tool results, and output. Claude Opus 4.7 sees a running countdown and relies on it to prioritize work and to finish gracefully as tokens are consumed. Requests had to carry this beta header value:

```
task-budgets-2026-03-13
```